**A state model for a self-managed message thread**

Message threads are a Claude Messages API beta (`message-threads-2026-08-12`) in which the server briefly stores a conversation. Python code that drives one without the SDK's thread helper can be described as four states, defined by the variables `previous_id`, `replayed` and `threaded`.

**No thread yet** (`previous_id is None`). The turn sends a create request: `system`, `messages=history + new_messages`, `thread={"type": "create"}` and the beta, with `history` being the application's own copy of the conversation.

**Live** (`previous_id` set, `replayed` false). The turn sends a continue request. On `thread_not_found`, `thread_already_continued` or `thread_continue_in_flight`, it replays: it issues that same create request, starts a new thread, and adopts the new reply's `id`.

**Just replayed** (`replayed` true). The assignment `replayed = previous_id is not None`, run after each successful create, marks a thread that replaced another. A continue that succeeds clears the flag and returns to *Live*. A `thread_already_continued` or `thread_continue_in_flight` error triggers a further replay, exactly as in *Live*. A `thread_not_found` is treated differently here: the code stops threading, which spares it from replaying the conversation on every turn.

**Unthreaded** (`threaded` false). Every turn goes out in full without `thread`.

Two transitions cut across the states. A `thread_unsupported_request` error leads to *Unthreaded* and the turn is resent at once. On a create request, whether first turn or replay, that is the sole error absorbed, and any other `anthropic.APIStatusError` is re-raised.

The second is a reply with `stop_reason == "refusal"`. The code sets `previous_id = None`, records nothing in `history` and returns the reply, so even a replay's new `id` is discarded and a threaded conversation is back at *No thread yet*. The next turn omits or rephrases the refused messages, while still answering any pending `tool_use` with a `tool_result`.